**We haven't connected Slack to our setup. Can we still use the launch-watcher agent from claude-for-legal's product-legal plugin?**

Yes. Posting the agent's digest of upcoming launches to Slack does require a Slack MCP server configured in your environment, but Slack is only one way to deliver it. When no Slack MCP is available, the launch-watcher agent is instructed to write the digest to a file instead, with a name such as `launch-radar-[date].md`. Its definition explains that the filtering logic is independent of the delivery path, so the selection of tickets that need legal attention works the same whether the result goes to a channel or a file.